Arjun tries to load a dashboard export's data file with one JSON parse call and gets a syntax error. On another export, the file name he hard-coded is not in the archive.

For a Claude Data dashboard (`claude_dashboards`) or Claude Motion film (`claude_motion`), the ZIP from the Compliance API's Download Code Artifact Content endpoint (`multi_file_format=zip`) stores content in `files/_data.jsonl`, with one JSON object per line. Each line has a `type`. A `record` line has `collection`, `key` and `data`. The `end` line comes last and has `whole`.

If records may be missing, the file is named `files/_data.partial.jsonl` and `whole` is `false`. Arjun should parse line by line, look for both file names, and read `whole`. He should ignore unknown types and fields, and remember that the format of `collection`, `key` and `data` is app-specific and can change without notice.